The `amount` field on the cost endpoint of Claude Platform's Usage and Cost Analytics API is expressed in cents, and adding it up across rows yields an organization's dollar profile. The request uses three groupings and the same date range as the matching usage read:

```
GET /v1/organizations/analytics/cost
  group_by[]=model
  group_by[]=cost_type
  group_by[]=token_type
  starting_at=<same as the usage read>
  ending_at=<same as the usage read>
```

A summed `amount` of 12000 means $120, not $12,000.